**`permissions.allow` and `permissions.additionalDirectories` in a project's settings**

In Claude Code, `permissions.allow` rules pre-approve actions, and `permissions.additionalDirectories` entries extend where Claude can read and edit files. Both grant capability. When they sit in a project's `.claude/settings.json`, Claude Code therefore applies them only after you accept the workspace trust dialog for that folder. The same file's `deny` and `ask` rules aren't affected by trust, because all they do is restrict.